Only two values may differ between the first and later Terraform applies for an Enterprise Frontier Safeguards (EFS) bucket on Amazon S3: `review_expiry_days`, and `transcripts_expiry_days` if Anthropic has given a new number. The region and every other variable stay fixed, and the bucket configuration, bucket policy, key policy, roles and their policies must not otherwise be edited. A new `organization_id` or `user_profile_id` makes the apply stop and explain why. Overriding that swaps out the roles, locking Anthropic out of a bucket that already passed "Test setup" in the Claude Console, because both IDs and `bucket_name` feed the 20-character digest in the role names.